Every Friday, a developer at a farm-supply cooperative pastes a dozen questions into her Claude-powered pest-identification helper and eyeballs the answers. She has no script for it, and a model migration is coming.

The Claude API skill's `/claude-api build-eval` workflow turns that habit into an eval: input examples, a way to run the app on each, and a way to grade each output. Because her project has no runner to adapt, the workflow copies `shared/evals/report/runner-scaffold.mjs` into her repository. The app-specific work is three functions:

- `loadCases` supplies the input examples.
- `runCase` runs the helper on one case.
- `gradeCase` grades the output.

The script runs with `node` or `bun`, whichever is on PATH. Its first run exits with code 2 until she runs it once herself with `--approve-harness`.